**A 403 while revoking a Claude API key**

An HTTP 403 response to an attempt to revoke a Claude API key can carry either of two specific codes, so the status number alone doesn't tell them apart. One is `sandbox_egress_restricted` and the other is `api_key_requester_unconfirmed`; the code is read from `error.details.error_code`. Both are listed for the beta Revoke API Key endpoint (`POST /v1/organizations/api_keys/{api_key_id}/revoke`). Error handling should also cover the general HTTP errors that any method may return.